The checkbox **See, create, edit, and delete your Anthropic-managed Claude Platform resources** can be part of Google's consent screen for the Claude Console in Claude Models on Google Cloud (Anthropic managed). When Google displays it, select it and then click **Continue**. Skipping it leaves the Claude Console unable to connect, and you are asked to try again. On the same screen, choose the Google account that you use in the Google Cloud console.